Moving an app from Claude Opus 5.6 or Claude Sonnet 5.6 to another model can make its thinking-token counter go quiet on the Claude API. Those two models return estimates no matter which `display` value controls the thinking output. Every other model returns them for all values but one, so an app that asks for summaries loses its estimates after the switch. The excluded value is `"summarized"`, and the estimates in question are the beta ones from the `thinking-token-count-2026-05-13` header.